Tomás is a backend developer wiring his startup's product to a payments provider, and one part of his code keeps failing. He has been switching between his editor and the provider's reference pages, trying to work out the recommended way to do it.

If the provider is Airwallex, the Airwallex plugin in the Claude marketplace covers this case. Its listing describes building and debugging an integration "by connecting Airwallex's documentation to Claude, allowing Claude to implement integration best practices." The mechanism Airwallex describes is the documentation link: with Airwallex's own docs connected, Claude can apply the practices those docs set out. The listing names both building and debugging, so it applies to Tomás fixing existing code as well as to a developer starting fresh.